Class balance refers to how labels are distributed across the cases of a classification-style eval. Claude Platform's eval health checklist asks for two steps here. First, check the label distribution. Second, report the majority-class baseline, the score obtained by predicting the most frequent label every time, alongside the model scores. Readers then see each model result next to what a trivial strategy would have earned on the same set.